A case that keeps failing in an eval of a Claude-powered app can be traced to a missing fact, a questionable grade, a run that errored, content organized so that it goes unreached, or random flips between runs of the same code. Each cause needs a different response, so a stalled hill-climbing loop sorts its leftover failures before changing anything more. The names of the five buckets, in that order, are artifact gap, grader disagreement, harness / infra, structural, and variance.